**Checking whether a cluster and a laptop are ready**

An infrastructure lead at a university lab has been asked whether the lab's existing Kubernetes cluster can host agent sessions for a research group. She wants a checklist before she promises anything.

The feature in question is the self-hosted sandboxes of Claude Managed Agents, which run as one gVisor pod per session. The cluster must provide three things:

1. Nodes that can run gVisor, the sandboxed runtime that the pods use.
2. The Agent Sandbox controller, which manages the sandbox pods.
3. A CNI, the cluster's network plugin, that enforces NetworkPolicy.

The machine that she installs from has two requirements of its own: `kubectl` 1.27 or newer and `helm` 3 or newer. Her old workstation still carries `kubectl` 1.25, so she updates it before installing the Helm chart `cma-sandboxes`.